Vague handoffs followed by output that misses the mark are the expected result when training for Claude Code or Claude Cowork leaves one behavior untaught. Both agentic products reward people who say plainly what they want before Claude begins. Anthropic's AI Fluency Index found that these people are also more likely to specify a format, more deliberate about interaction style and better at breaking tasks down. The behavior is called clarifying the goal, and the Index treats it as the signature move, or gateway behavior, for these two products.